Anthropic-defined schemas appear on some client tools in the Claude API, with `bash` and `text_editor` as examples. A client tool is one that runs in the developer's application, and these two sit in that category next to user-defined tools. The schema's origin does not turn them into server tools, which Anthropic runs on its infrastructure. When Claude calls `bash` or `text_editor`, the developer's code performs the operation and sends back a `tool_result`.